**I own our Team workspace. Where's the organization switch that lets members use apps and folders in Claude Duet for Mac?**

Apps and folders follow your organization's Computer use setting for Claude Desktop, which is off by default. An Owner or Primary Owner turns it on in Organization settings > Capabilities > Claude Desktop > Computer use. If it's already on for Claude Desktop, it's on for Claude Duet too.

Members with a custom role also need the Computer use permission. Each member still chooses whether to use it. Computer use, which lets Claude see, click, and type in allowed apps, is in beta, and some organization configurations make it and folders unavailable.